**What does a sensible iteration loop look like for MCP server development?**

Experienced Python dev, new to MCP. I'd like a tight edit-and-test cycle and a way to tell whether a bug is in my server.

**Answer:** Build the loop around the MCP Inspector, which is included in the Python MCP SDK and starts with:

```bash
mcp dev mcp_server.py
```

The cycle has four parts. Change your MCP server code, then test individual tools through the inspector. Verify the results there, which requires no full application setup, and debug any issues in isolation. Activate your Python environment before running the command, and have Node.js 22.19 or later installed, because `mcp dev` now starts version 2 of the inspector.